The local-sessions index message is a transient 503 in the Compliance API:

```text
The local-sessions index is temporarily unavailable. Try again shortly.
```

It has the type `overloaded_error` and means that listings of local sessions, which run on users' machines, are briefly unavailable because of load or a backend condition. Retry with exponential backoff. The failed request returned no data, so keep the `page` cursor where it was.